Because Terraform loads every `.tf` file in a folder, a storage setup file saved beside other Terraform files would be loaded together with them, so give it an empty folder. Next, `aws sts get-caller-identity` should report the AWS account that will hold the bucket. The tooling must also meet two version requirements: AWS provider version 5 or 6, and Terraform at 1.5 or newer. These are the preparations for the Terraform file that the Claude Console provides for Enterprise Frontier Safeguards (beta) customer-owned storage on Amazon S3.